The add-options-and-sizes skill belongs to the Create Listing for Etsy plugin in the Claude marketplace. It sets up options such as size, colour or style on an Etsy listing and gives each combination a price and stock. The skill is used when a seller wants variations, sizes, colours or different prices in one listing.